# Support replies: customers asking about their spend limit

These replies are for teams whose product uses Linked billing, a beta capability of Claude Platform OAuth in which a customer links their organization and the app bills Claude API requests to it. The customer's spend cap bounds what the app can bill them per month. Customers may call it a monthly spend limit, the wording on the approval page. The rules hold for the person who links and for the customer's Admin and Billing members in the Claude Console.

**"It won't accept $200."** Check the app's status. While it's **Testing**, **In review**, or **Not approved**, a cap is mandatory and $50 USD is the ceiling. The field opens at $50 USD, **Continue without a limit** is absent, and the Console doesn't allow removing the cap.

**"You've launched, but I'm still limited to $40."** Going live doesn't reset a cap saved during testing. Tell the customer that they can now raise it or remove it.

**"Do I have to enter an amount?"** Not for a live app. The cap is optional, the field is blank to begin with, and the approval page offers **Continue without a limit**. There's no practical maximum, and the cap can be removed later in the Console.

**"Your app is in review again. Will my $500 cap drop?"** No. An organization that is already linked retains its setting while a change to the live app awaits approval, whether that's above $50 USD or no cap. A change to the cap during that time follows the testing rules. Meanwhile **Who can link** reads **Test users only**, and the earlier **Test users** list returns for you to edit.